Overnight, a sales team's note-taking bot tried the same Zoom call again and again and failed every time. The on-call engineer, Marcus, wonders which failures are worth another attempt and which will never clear by waiting.

According to the Meeting SDK Bot (Linux) guide in the partner-built Zoom plugin (anthropics/knowledge-work-plugins), two join errors mean the bot should abort rather than retry.

`MEETING_FAIL_INCORRECT_MEETING_NUMBER` means the meeting ID is wrong. The guide classes this as a configuration error, so the ID has to be corrected.

`MEETING_FAIL_INVALID_TOKEN` means the OBF token is invalid or expired. OBF stands for "on behalf of": the token lets the bot join for a particular Zoom user. A new one is needed, and the guide requests it this way:

```bash
curl -X POST "https://api.zoom.us/v2/users/{userId}/token?type=obf&ttl=7200" \
  -H "Authorization: Bearer YOUR_ACCESS_TOKEN"
```